Farid is writing the code that reads his tutoring agent's saved conversations back from a database. His draft throws an error when no matching conversation exists, and he is unsure when the read will even happen.

That code is the required `load` method of a Claude Agent SDK `SessionStore`, the adapter that mirrors transcripts to your own backend. For an unknown session, `load` must return `null` in TypeScript or `None` in Python, so Farid replaces the throw.

```typescript
load(key: SessionKey): Promise<SessionStoreEntry[] | null>;
```

The SDK calls `load` before the subprocess spawns in two cases: when `resume` is set, and when `continue: true` resolves the newest session in the store. It also calls `load` once per session during listing, when the store lacks the optional `listSessionSummaries` method and listing falls back to reading sessions individually.